Messaging Pillars is the name of a check in the `brand-review` skill from Anthropic's Marketing plugin, used when brand guidelines are configured. The skill describes messaging pillars as key themes that a brand consistently communicates. The check asks whether the content aligns with the defined pillars or value propositions, whether its claims are consistent with approved messaging, and whether it reinforces or contradicts the brand's positioning.